Follow a storage destination through its life in Enterprise Frontier Safeguards (beta, Claude Platform on AWS) and each stage has an IAM action. Connecting it takes `RegisterAccountExternalStorage`, and running **Test setup** takes `ActivateAccountExternalStorage`. Listing destinations needs `ListAccountExternalStorages`, while viewing one needs `GetAccountExternalStorage`. A new display name calls for `UpdateAccountExternalStorage`. Deleting the destination, which leaves your S3 bucket untouched, requires `DeregisterAccountExternalStorage`. All six belong to `aws-external-anthropic` and are allowed on `Resource: "*"` in a policy of your own.